**Where credentials and MCP servers belong with `thread.toolRunner()`**

`thread.toolRunner()` runs the tool loop over a message thread (beta) in the Anthropic TypeScript SDK. A runner that resumes a call sends the tool results without that call's values. So if you use the runner, or might resume a reply by hand, set credentials and MCP servers on the thread itself and not on individual calls. Any per-call values have to be passed again after a failed call or a broken stream, and also when you pass a resumption token or disable resumption.